**Q: I assumed MCP had invented its own field for tying auth responses to a server. Why does it use plain `iss` instead?**

There is no custom field in the design. Model Context Protocol (MCP) proposal SEP-2468 (2026-03-25) considered MCP-specific issuer binding fields and rejected them in favor of established OAuth and OpenID Connect (OIDC) mechanisms. The `iss` (issuer) value is already used in OpenID Connect and in JWT-based token validation, and the proposal extends it to MCP authorization responses. It gives three reasons: MCP can draw on knowledge and tooling the ecosystem already has, it avoids creating security mechanisms unique to MCP, and deployments get security that is clear and auditable.